The tool-level `model` field of the Claude API advisor tool (beta) picks the advisor, the higher-intelligence model that supplies guidance. It is separate from the request's top-level `model`, which names the faster, lower-cost executor. The definition below makes Claude Opus 5.6 the advisor:

```json
{"type": "advisor_20260301", "name": "advisor", "model": "claude-opus-5-6"}
```

Claude Opus 5.6 requires data retention. When the organization sending the request doesn't meet that requirement, the API answers with `400 invalid_request_error`.